Checkout on a small online shop sometimes feels slow, and Diego, its site reliability engineer, wants to know how much of the delay comes from the step where a C# service asks Claude on Vertex AI to write an order note. He has wrapped each call in stopwatch code, but those timings never show up next to the traces from his other services.

The Anthropic C# SDK can report into those traces itself. Version 0.6.0 of its Anthropic.Vertex package, released on 2026-10-14, added native support for OpenTelemetry tracing, which records operations as timed spans. To get the SDK's spans, Diego adds this source to his tracer provider:

```
com.anthropic.sdk.csharp*
```

The trailing asterisk is part of the value. With the source registered, he can retire the stopwatch code.